**Putting a bearer token into a cluster for the self-hosted Agent Proxy**

In Kubernetes, a token meant for Claude Code's self-hosted Agent Proxy is entered at a silent prompt in your own Bash terminal, given the `Bearer ` prefix, and piped to `kubectl` over standard input. The shell variable is unset afterward. Enter the token only once the command is waiting, and fill in the proxy's own cluster context and namespace:

```bash
read -rs TOKEN && [ -n "$TOKEN" ] && printf 'Bearer %s' "$TOKEN" | kubectl --context '<context>' -n '<namespace>' create secret generic example-api-token --from-file=example-api-token=/dev/stdin; unset TOKEN
```

The result is a Kubernetes Secret named `example-api-token` that holds nothing but the value.